A cookie on Anthropic's websites can come from another company and still be impossible to refuse, because the necessary category includes third-party cookies. A 30-minute security cookie from Cloudflare is `__cf_bm`, and Cloudflare's 1-year security cookie is `cf_clearance`. Another 1-year security cookie, from Stripe, is `__stripe_mid`. Various functionality and security cookies on google.com are listed as Google security cookies. Intercom and YouTube also supply necessary cookies.